**Q: I'm about to restrict some connectors for a custom role. What will people actually see, so I can warn the help desk?**

On Claude Enterprise plans it depends on the restriction. A connector blocked for the member's role doesn't appear in their connector menu at all. A blocked tool on a connector they can still see is grayed out in their connector settings with the message "This tool is not enabled for your role. Contact your administrator." A tool capped at "Always ask" keeps working and shows a lock icon; its approval menu offers only "Needs approval" and "Blocked," and Claude asks before each call in chats and in tasks the member starts. A role's "Always ask" adds no confirmation in Claude Code sessions in Claude Desktop that run locally or over SSH.